**Q: I'm new to Claude and have a Pro account that I also use for Claude Code. Can Anthropic use my conversations and coding work to improve Claude?**

It may, if you choose to allow it. Anthropic's Privacy Policy changes announced for September 28, 2025, whose effective date later moved to October 8, 2025, stated that it may use chats and coding sessions to improve Claude for users of its consumer products who choose to permit that. The consumer products named were Claude Free, Pro, and Max, along with Claude Code when it is used with one of those accounts. Your Pro chats and the Claude Code sessions under that account both fall within this description.